Once a summary comes back, does the app need to delete the old turns itself? The developer of a sailing-trip logbook assistant asked this while sketching a function to slice her message list.

She does not need that function. With threshold compaction, the beta Messages API feature enabled by the `compact_20260112` edit and the `compact-2026-01-12` beta header, the summary arrives inside the response as a `compaction` block. When a later request includes that block, the API automatically drops every content block that precedes it and continues the conversation from the summary.

Her job is to keep the block in the history by appending the full response content. In Python:

```python
messages.append({"role": "assistant", "content": response.content})
```

The earlier logbook exchanges can remain in her list, since the API discards whatever sits before the `compaction` block.